The Project Artifact plugin, which builds tabbed project status pages and publishes them as claude.ai artifacts, is designed for work that runs along several workstreams and is tracked over time. Its marketplace listing names three kinds of project in particular: migrations, launches and research efforts. Beyond those three, it is meant for any initiative that has multiple workstreams followed over time.